**Automated reporting in the Claude Code ROI Measurement Guide**

The Claude Code ROI Measurement Guide (ROI meaning return on investment) includes automated reporting, which integrates with Linear to produce productivity reports. Two files in its repository, anthropics/claude-code-monitoring-guide, relate to these reports. `report-generation-prompt.md` is a prompt template for generating productivity reports, and `sample-report-output.md` holds examples of the automated reports.